**What output tells me that every Agent Sandbox object is now stored as `v1beta1`? This is for self-hosted Claude Managed Agents on GKE.**

You're done when every line from this loop ends in `patched (no change)`. It sends an empty merge patch to each sandbox, claim, template and warm pool in all namespaces:

```bash
for type in sandboxes.agents.x-k8s.io sandboxclaims.extensions.agents.x-k8s.io \
  sandboxtemplates.extensions.agents.x-k8s.io \
  sandboxwarmpools.extensions.agents.x-k8s.io; do
  kubectl get "$type" -A \
    -o jsonpath='{range .items[*]}{.metadata.namespace} {.metadata.name}{"\n"}{end}' |
    while read -r namespace name; do
      kubectl -n "$namespace" patch "$type" "$name" --type=merge -p '{}'
    done
done
```

If other applications use Agent Sandbox, migrate their objects before you run it. For any refused patch, fix the cause and run the loop again until all lines show that ending.